A contracts manager at a furniture retailer inherits dozens of vendor agreements, and every week a colleague asks whether some subscription is about to roll over. She needs one place that holds the dates and warns her in time.

The renewal-tracker skill does that job. It belongs to the commercial-legal plugin in Anthropic's claude-for-legal GitHub repository. The skill maintains a renewal register, shows contracts whose cancel-by deadlines are approaching, and warns before notice windows close. Its reasoning is that nobody reads a contract twice, so the renewal date gets extracted once, at review time, and stored.

It is meant for requests such as "what's renewing soon", "did we miss a cancellation window" or "add this to the renewal tracker". It can also run on a scheduled basis, and it receives handoffs from the saas-msa-review skill when a review finds a renewal clause.